**The `make_nws_request` helper in the Python MCP weather server**

`make_nws_request(url)` fetches data from the National Weather Service (NWS) API in the Model Context Protocol (MCP) weather server tutorial for the Python SDK, 2.4.0 or higher. It opens an `httpx2.AsyncClient`, sends the `User-Agent` and `Accept: application/geo+json` headers with `timeout=30.0`, calls `raise_for_status()` and returns the parsed JSON. Any exception makes it return `None`.

```python
USER_AGENT = "weather-app/1.0"

async def make_nws_request(url: str) -> dict[str, Any] | None:
    """Make a request to the NWS API with proper error handling."""
    headers = {"User-Agent": USER_AGENT, "Accept": "application/geo+json"}
    async with httpx2.AsyncClient() as client:
        try:
            response = await client.get(url, headers=headers, timeout=30.0)
            response.raise_for_status()
            return response.json()
        except Exception:
            return None
```